An outdated instruction does more harm in Claude Code than an absent one, since a stale note actively points Claude in the wrong direction. Such notes can linger in the project file that is sent at the front of every turn, `CLAUDE.md`. The remedy is to read that file from start to finish every few weeks and remove anything that has stopped being true. A note whose reason for existing has been forgotten should be deleted as well.